**I edited a SEP file in the MCP repo. How do I update the rendered docs page and confirm it matches? A finished example would help too.**

Two npm scripts in the modelcontextprotocol/modelcontextprotocol repository handle the rendered pages for Model Context Protocol (MCP) Specification Enhancement Proposals (SEPs):

```bash
npm run generate:seps
npm run check:seps
```

The first, `npm run generate:seps`, renders the SEP files from `seps/` into `docs/seps/`. The second, `npm run check:seps`, verifies that the rendered pages are current.

For a worked example, read SEP-2567, a Final Standards Track SEP. The structure that SEPs follow is set out in `seps/TEMPLATE.md`.